**`onUnsharingWindowsChanged` is in the Windows delegate template for the Zoom Video SDK, so I figure I can rely on it in my Windows app?**

You shouldn't. The callback does appear in the Windows `IZoomVideoSDKDelegate` template of the Zoom plugin's delegate reference, but its comment there labels it macOS only: it is called when the list of unsharing windows changes. It still belongs in your class, because the reference requires every delegate method to be implemented, even if empty.

```cpp
void onUnsharingWindowsChanged(IVideoSDKVector<void*>* windowsList,
                               IZoomVideoSDKShareHelper* pShareHelper,
                               IZoomVideoSDKUser* pUser,
                               IZoomVideoSDKShareAction* pShareAction) override {
    // Called when list of unsharing windows changes (macOS only)
}
```

Its neighbours in the template are `onShareSettingChanged`, called when share settings change, and `onSharingActiveMonitorChanged`, called when the active monitors displaying the share change.